# Checking outbound network access before enabling Cowork

Samir owns the Claude Team plan for a small game studio whose members see Chat and Cowork as separate options. He is about to switch Cowork back on and wants to know which outside addresses its tasks can reach. He assumes a single list governs all of Claude's internet use.

Cowork respects the organization's current network egress permissions, meaning its rules for outbound network access. On Team and Enterprise plans, owners should review these before enabling Cowork, in **Organization settings > Capabilities** under **Code execution**.

Samir's assumption needs correcting, though. Network egress permissions don't apply to web fetch, web search, artifacts, or MCPs, including Claude in Chrome. A strict allowlist under **Code execution** leaves those features unaffected, so he has to consider them separately from the network settings.